**Sending only the newest output is a mistake**

On the third batch of a long turn, it is easy to pass back just what the second batch returned. Claude (for example `claude-sonnet-5-6`) needs its earlier output to carry on, so the blocks from the first response belong in the request too. Under the Resumable Messages beta, the Message Batch request merges them and ends with a single message, or adds none when nothing is complete yet. That merged message has the `assistant` role and holds the `content` blocks of every response in the turn.